The `display` key of the `thinking` field in the Claude Messages API controls whether thinking blocks carry readable text. A thinking block is the part of a response that comes from Claude's reasoning, and its text is hidden by default. With `display` set to `"summarized"`, each block holds a summary that an app can show to users or a developer can read while debugging a prompt. The block never holds the raw thinking. Asking for the summary leaves the cost unchanged.

```python
thinking={"type": "adaptive", "display": "summarized"}
```